**Spending limits for Claude Managed Agents sessions**

In Claude Managed Agents (beta, header `managed-agents-2026-04-01`), a session is an instance of an agent running within an environment. A developer who wants to limit what one session can spend passes the optional `budget` object in the request that creates it.

The budget is measured in list cost. The platform prices everything the session consumes at public list rates and keeps a running total. Once that total reaches `max_list_cost`, the session issues no new model requests.

The object has two parts. Its `type` is always `limit`. Its `max_list_cost` is a nested object holding an `amount` and a `currency`, and the only currency supported at present is `USD`.

The `amount` deserves care, because it is counted in whole US cents and written as a string:

| `amount` | Cap in USD |
|---|---|
| `"125"` | $1.25 |
| `"500"` | $5 |

A string is required instead of a number so that floating-point rounding never touches the value.

When the cap is reached, the session pauses and goes idle, and its stop reason is `budget_reached`. The check happens between model requests, not in the middle of one. A request that is underway when the total crosses the line is allowed to finish, so the final list cost of a session can end up a fraction above the amount that was set.